**Q: Listing dreams on Google Cloud, Anthropic managed: which URL, which auth?**

The beta List Dreams request goes to `claude.googleapis.com`, and the URL path contains your project, the `global` location and your workspace ID, followed by `/invoke/v1/dreams`. For authentication, the example sends a bearer token printed by `gcloud auth application-default print-access-token`. It also includes `anthropic-version: 2026-10-21` and `anthropic-beta: dreaming-2026-04-21`. Set `ANTHROPIC_GOOGLE_CLOUD_PROJECT` and `ANTHROPIC_GOOGLE_CLOUD_WORKSPACE_ID` first, then run:

```bash
curl https://claude.googleapis.com/v1/projects/$ANTHROPIC_GOOGLE_CLOUD_PROJECT/locations/global/workspaces/$ANTHROPIC_GOOGLE_CLOUD_WORKSPACE_ID/invoke/v1/dreams \
    -H 'anthropic-version: 2026-10-21' \
    -H 'anthropic-beta: dreaming-2026-04-21' \
    -H "Authorization: Bearer $(gcloud auth application-default print-access-token)"
```